Concierge is Sanofi's internal assistant, and it is powered by Claude. In a statement on Anthropic's Claude for Life Science Teams page, Sanofi says roughly 60,000 employees use Concierge every day, across every business unit from R&D to HR to engineering. Sanofi also says that Claude's models have consistently proven to be the best for its highest-value work, and that adoption has grown faster than anything the company has ever deployed.